**The `document_id` path parameter**

`document_id` is the single path parameter of Get project document metadata, a compliance endpoint of the Claude API. It is a string holding the document's tagged ID, a value that looks like `claude_proj_doc_abc123`, and it selects the project document whose metadata is returned. With that example ID filled in, the request line reads as follows.

```
GET /v1/compliance/apps/projects/documents/claude_proj_doc_abc123/metadata
```